**Does promoting someone to Owner give them more models?**

*Q: One of my analysts needs access to more models in Claude for Government. I figured I'd just bump her from User to Owner. That should do it, right?*

No, a promotion won't change her models. In a Claude for Government organization, role and seat tier are separate settings with separate jobs. The role decides what a member can manage. The seat tier decides which models the member can use and how much. Model access comes from the seat tier, never from the role.

To change what she can use, open Users in the organization's admin view and choose a different tier from her Seat tier dropdown. If directory groups set tiers in your organization, change the group in your identity provider, because a manual change can be overwritten while sync is connected.